A version, a beta value and a credential have to appear on every cURL call when you connect a Google Cloud Storage bucket as customer-owned storage for Enterprise Frontier Safeguards (beta) on Claude Platform. The version is `2026-10-21`, sent in `anthropic-version`. The beta value is `efs-2026-10-01`, sent in `anthropic-beta`. For the credential, read an `org:admin` access token from the shell variable `$ANTHROPIC_AUTH_TOKEN` and place it after `Bearer` in the `authorization` header. The account behind that token needs the admin role. Together, the three headers are `anthropic-version: 2026-10-21`, `anthropic-beta: efs-2026-10-01` and `authorization: Bearer` with the token.